The financial-statements skill in Anthropic's finance plugin includes example materiality thresholds, the limits above which a variance requires investigation. They vary with the size of the line item, and the skill says to adjust them for each organization.

| Line Item Size | Dollar Threshold | Percentage Threshold |
|---|---|---|
| > $10M | $500K | 5% |
| $1M - $10M | $100K | 10% |
| < $1M | $50K | 15% |

Larger line items carry a higher dollar limit and a lower percentage limit.